Five tools make up the legal integration that Harvey offers in the Claude marketplace. Two of them, List Vault Projects and List Knowledge Sources, show which Vault projects and knowledge sources are available. The remaining three are named Ask Harvey With Knowledge Source, Ask Harvey About Vault Project, and Ask Harvey. All five belong to the Harvey MCP server, which brings Harvey's legal intelligence into Claude.